**Worked example: customizing a standup skill**

A user writes, "customize the standup skill — we do async standups in #eng-updates every morning". The plugin has no `~~` placeholders (the markers of an unconfigured template) and the request names one part, so the cowork-plugin-customizer skill from Anthropic's knowledge-work-plugins repository treats this as scoped customization. Its instructions keep Claude on the standup-related sections, with no scan of the entire plugin and no unrelated suggestions.

Phase 0, Gather User Intent, runs for scoped and general customization only. This user supplied context, so Claude records it to pre-fill answers in Phase 3, where the changes are carried out, and does not ask again about the channel or the timing. Had the user given no details, Claude would ask a single short, open-ended question through AskUserQuestion, along the lines of the skill's sample "What changes do you have in mind for the brief skill?"

Phase 1 turns to knowledge MCPs, the connections to the company's internal chat, documents and email. Within the scope of the request, Claude looks for tool names and services, processes and workflows, team conventions (naming, statuses, estimation scales) and configuration values (workspace IDs, project names, team identifiers). Chat/Slack MCPs can supply tool mentions, integrations and workflow discussions. Document MCPs hold onboarding docs, tool guides and setup instructions, and email MCPs hold license notifications, admin emails and setup invitations. Query patterns by category are in `references/search-strategies.md`.

Everything that the user sees has to be plain and nontechnical. The skill offers "Learn how standup prep works at Company" as a good todo item and "Replace placeholders in skills/standup-prep/SKILL.md" as a bad one.